**Q: I've copied the `.claude/` folder from cwc-long-running-agents into my project. What do I have to change or watch for before trusting the hooks?**

The README of anthropics/cwc-long-running-agents names three steps. First, point `RESULTS_FILE` at your project's actual results file. Second, adjust the evidence-file pattern in `track-read.sh`, which determines the files that count as evidence, such as screenshots, console logs and result files. Third, run `claude` from the directory that contains `.claude/`, because the hooks are not loaded when you launch from a subdirectory. Keep in mind as well that the README describes the files as example ingredients and the repo as an event demo that is not maintained.